The automatic move of local Claude Cowork projects to the Claude account, done by Claude Desktop, leaves each project's folders and files on the computer. Nothing is uploaded or deleted. Earlier sessions on that computer also stay there, listed under the project in Claude Desktop. The move concerns projects created from a folder on the computer; it happens on Pro, Max, and Ultra plans, and on Team and Enterprise plans once Chat and Cowork unified is on for the user.